Beta token rotation is something to skip when upgrading an MCP tunnel that runs release 3.0.0 or later in Claude Enterprise. Rotating the token disconnects every tunnel client that uses it. Before migrating a tunnel that dates from the research preview, look at its page in **Organization settings > Tunnels** in claude.ai, and if a **Beta token** appears there, leave it unchanged for the upgrade.